**Quick way to check which Claude org a credential belongs to? Python SDK.**

Call the Admin API's organization info endpoint, `/v1/organizations/me`. It returns the organization of whichever credential made the request. With the Anthropic Python SDK:

```python
import anthropic

client = anthropic.Anthropic()

organization = client.organization.retrieve()

print(f"id: {organization.id}")
print(f"name: {organization.name}")
```

The JSON response has three fields, `id`, `type`, and `name`, and `type` is `"organization"`:

```json
{
  "id": "12345678-1234-5678-1234-567812345678",
  "type": "organization",
  "name": "Organization Name"
}
```

You pass no organization ID, because the credential determines the result. The endpoint applies to Claude Console organizations and to Claude Enterprise organizations, which call it with an Enterprise Admin API key.